# Questions and Answers on the Claude Code Discord Plugin's Behavior

These answers concern the Discord plugin in Anthropic's claude-plugins-official repository, which connects a Discord bot to Claude Code.

**How can other people be stopped from adding the bot to their servers?**
Switch off **Public Bot** on the Bot tab of the Discord Developer Portal. The toggle starts on. Once it is off, only the owner's account can install the bot. It is the first access gate, and enforcement comes from Discord, not from the plugin's process.

**Why does the bot ignore ordinary chat in a server channel that has been enabled?**
Enabled channels default to `requireMention: true`, so the bot answers only @mentions and replies. Adding the channel with `--no-mention` makes it process every message:

```
/discord:access group add 846209781206941736 --no-mention
```

**Can triggering be limited to certain members?**
Yes. The same command takes `--allow id1,id2`, a list of user IDs.

**Why does a long answer arrive in pieces?**
Discord rejects messages over 2000 characters. The `textChunkLimit` setting fixes the split threshold, with that figure as its hard ceiling.

**What decides where the text is cut?**
The `chunkMode` setting does. Its `length` value cuts exactly at the limit, and its `newline` value prefers paragraph boundaries.

**Why is only the first piece threaded under the question?**
That is the default of `replyToMode`, named `first`. Setting it to `all` threads each chunk under the inbound message, and `off` sends every chunk as a standalone message. These keys are changed with `/discord:access set <key> <value>`.